**Can failed `ant` calls be formatted differently from successful ones? I'd like errors in YAML and results in JSON.**

Yes. The Anthropic CLI has a separate pair of global flags for error responses. `--format-error` picks the error's format in the way `--format` does for normal output, and `--transform-error` applies a GJSON path (a field-selection expression) to the error in the way `--transform` does.

```sh
ant beta:agents retrieve --agent-id agent_01... \
  --format json --format-error yaml
```

To cut an error down to certain fields, add `--transform-error` with a path that matches the error response. If that path selects a string, `-r` (`--raw-output`) prints it unquoted, provided you are on `ant` 2.7.0 or later.